A team runs Claude against a remote desktop to export reports from an accounting package. Their cleanup code drops the VNC connection first, and they worry about an action still running at that moment. The beta computer toolset in the Claude Python and TypeScript SDKs has an order for this. A driver, meaning the team's subclass of `BetaAbstractComputerToolset20260801`, overrides `close()` and calls the base class version first, so that no call is still using the desktop. Only after that does it close its own display connection.

```typescript
override async close(): Promise<void> {
  await super.close(); // first
  await this.display.close();
}
```

`this.display` is the team's wrapper around the VNC client. The `await` on `super.close()` makes the connection close afterward. A Python driver follows the same order, with `super().close()` before `self.display.close()`.